Oleg, a QA analyst, already has a Claude Code command that runs the whole test suite. What he lacks is a second step that takes the resulting output and makes sense of it.

The pipeline pattern covers this case. In `advanced-workflows.md`, a reference of the command-development skill in Anthropic's plugin-dev plugin, it means a slash command that processes output from previous commands. The example analyzes test failures and opens like this:

```markdown
---
description: Analyze test failures
---

# Analyze Test Failures

## Step 1: Get test results
(Run /test-all first if not done)

Reading test output...
```

Because the analysis works on existing test output, its first step notes that `/test-all` should be run first if it hasn't been. Oleg runs `/test-all`, then the analysis command, which goes on to categorize the failures, prioritize them and generate a fix plan.